The advisor strategy on the Claude Platform puts a smaller model, called the executor, in charge of the agent loop. The executor escalates on demand to a frontier model, which it consults for plans and corrections. The design suits serial work that is hard only in spots, for example a coding agent that takes many turns between a few real decisions. Spending on the frontier model scales with how often the executor gets stuck.